**Q: Linux sandbox, unix sockets: what was the fix in Claude Code 2.1.92, and does it depend on how I installed?**

Claude Code 2.1.92 made the Linux sandbox ship a helper called `apply-seccomp`. Including it restored unix-socket blocking for sandboxed commands, meaning commands running inside the sandbox were once again blocked from unix sockets. The helper was shipped in both the npm build and the native build of that release, so on Linux the restored blocking reached both kinds of installation rather than only one of them.